The Bash tool lets a Claude Agent SDK agent run Python scripts directly, among other things. As the Claude Cookbook tutorial "The chief of staff agent" (September 12, 2025) describes it, this opens access to procedural knowledge, complex computations, data analysis and other integrations beyond the agent's native capabilities. The tutorial lists processing data files, running financial models and generating visualizations as good scenarios for it.